A creator who wants Claude to analyze content performance, research an audience or build an automation on Instagram can make the request to Claude, and the work is carried out on their live account. Anthropic's customer case study attributes this direct access to Instagram to an MCP (Model Context Protocol) connector, which was built by the creator growth platform ChatPlace.